**I've set up some of the data connections for Anthropic's bio-research plugin, but I lost track of which ones. How can I tell what's hooked up?**

Run the plugin's `start` skill. Its second step instructs Claude to test which MCP servers are connected, MCP servers being the plugin's integrations with data sources and tools. Claude does the test by listing the available tools. It then sorts the results into three groups: "Literature & Data Sources", "Drug Discovery & Clinical" and "Visualization & AI". The step ends with Claude reporting which servers are connected and which are not yet set up, so the gaps in your configuration appear along with the working connections.